# How to run your first Claude Managed Agents notebook

Claude Managed Agents is Anthropic's hosted runtime for stateful, tool-using agents. The `managed_agents` directory of the GitHub repository anthropics/claude-cookbooks teaches it through Jupyter notebooks, and the starting procedure is short.

1. **Set your API key.** Put `ANTHROPIC_API_KEY` in your environment before opening anything.

   ```bash
   export ANTHROPIC_API_KEY="<your key>"
   ```

2. **Open `data_analyst_agent.ipynb` in Jupyter.** This notebook builds an analyst that turns a CSV into a narrative HTML report using pandas and plotly.

3. **Run the cells from top to bottom.** Every notebook in the directory installs its own dependencies, and it prompts you for whatever credentials it needs.

4. **Look in `example_data/` for the inputs.** All of the fixture data is kept there. That includes the input CSVs and supporting assets used by the applied cookbooks, as well as the planted-trap fixtures read by the guided tutorials. For a map of the directory, read `example_data/OVERVIEW.md`.

5. **Add a GitHub token when you reach material that needs one.** Three places require `GITHUB_TOKEN` on top of the API key:
   - the orchestrate-to-PR sidebar in `CMA_orchestrate_issue_to_pr.ipynb`
   - the vault-backed MCP example in `CMA_operate_in_production.ipynb`
   - the notebook `CMA_use_skills_from_a_repo.ipynb`

   A fine-grained personal access token (PAT) with public-repo read access is enough for these.

   ```bash
   export GITHUB_TOKEN="<fine-grained PAT>"
   ```